**I've been watching publish events to catch when an artifact's access changes, but I seem to be missing permission changes. What am I doing wrong?**

You're watching the wrong activity type. In the Compliance API activity feed, `claude_artifact_published` covers the publishing of a new artifact version (or, for artifacts created outside a chat, a save). Changes to who can access the artifact are recorded separately, as `claude_artifact_sharing_updated` activities. Filter on that type with the `activity_types[]` query parameter:

```
GET /v1/compliance/activities?activity_types[]=claude_artifact_sharing_updated
```

Keep paging until `has_more` is `false`, because a page can hold fewer than `limit` activities while more remain. Note that `activity_types[]` cannot be combined with `exclude_activity_types[]`.